**Q: Doesn't "idle" mean finished? I got `session.status_idle` from a Claude Managed Agents stream in PHP while a tool approval was still outstanding, and I'm confused.**

Idle doesn't always mean finished, so check the stop reason. When a `session.status_idle` event has `$event->stopReason->type` equal to `requires_action`, the session is waiting on your client, for example for a decision on a paused tool call. Your loop has to keep reading the stream in that case. Break on idle only when the stop reason type is anything else:

```php
foreach ($stream as $event) {
    // handle messages and answer paused tool calls here

    if ($event->type === 'session.status_idle' && $event->stopReason->type !== 'requires_action') {
        break;
    }
}
```

With the PHP SDK, answer each paused call at its own tool event, and also break on `session.status_terminated`.